**`"refusal"` ends a message thread, with one exception**

`"refusal"` as a `stop_reason` tells you to stop continuing a Claude message thread (beta). The refused turn might already sit in the server's copy of the conversation, and continue requests have no means of deleting it. Send a create request instead, with the turn that caused the refusal omitted or reworded:

```json
"thread": {"type": "create"}
```

The rule doesn't cover a response that includes a `compaction` block. In that case it was the summary that got refused, and the API stored nothing.